**Unexpected defaults after a multiagent update**

Two things can surprise a developer who migrates a Claude Managed Agents (beta) agent to a different multiagent type. Settings left out of the update fall back to their defaults, so `subagents.inline_agents` is on unless it was written as disabled. Meanwhile, sessions created before the update go on using the previous configuration. The first effect arises because a type change is a full replacement of the `multiagent` block, not a merge, so send every member you care about in that one update.